**Q: When did Claude show up in Microsoft 365 Copilot?**

Microsoft announced it on September 24, 2025. On that date, Microsoft said that Anthropic's Claude models were available in Microsoft 365 Copilot. Anthropic, in its own post the same day, said the move brought Claude to millions of enterprise users through Microsoft's productivity platform. The launch started in two places: Researcher, which is Microsoft's reasoning agent, and Copilot Studio, where users create and customize agents. The models offered were Claude Sonnet 4 and Claude Opus 4.1, which enterprise customers could choose alongside the existing model options.